`stdout` holds whatever Claude's code printed during programmatic tool calling, the Claude API feature in which a script in the code execution container (`code_execution_20260120` or later) calls your tools. The field sits in a `code_execution_result`, which is the `content` of a `code_execution_tool_result` block:

```json
{
  "type": "code_execution_result",
  "stdout": "Analysis complete. Top 5 customers identified from 847 total records.",
  "stderr": "",
  "return_code": 0,
  "content": []
}
```

The API returns this block once all of the script's tool calls have been satisfied and the code has completed.